Under Parallel Tool Use, Claude API responses can carry several tool calls at once. The behavior has a condition attached: parallel calls keep working only if the tool results follow the result-formatting rules. There are defined execution semantics for the multiple calls in a response, and a developer who does not want parallel tool calls can disable them.